The tool runner of the Anthropic Python SDK, `beta.messages.tool_runner`, executes a turn's computer actions in the order they appear when a computer toolset (`computer_toolset_20260801`, the family of desktop tools such as `screenshot` and `left_click`) is among its tools. At the first computer action that fails or is refused, it stops, and the turn's remaining computer actions are not run. This stop applies to computer actions only: any other tools called in that same turn still run.